**Q: Two tools registered with the Claude API. How does my code know which function to call and with what arguments?**

Both answers are on the `tool_use` block, the content block in which Claude requests a tool. Its `name` identifies the tool and its `input` holds the arguments. The Claude Cookbook's Python example for Claude Sonnet 5.5 dispatches between its mock `weather` and `news` functions like this:

```python
if tool_use_block.name == "weather":
    tool_result = weather(tool_use_block.input["location"])
elif tool_use_block.name == "news":
    tool_result = news(tool_use_block.input["topic"])
else:
    tool_result = {"error": "Unknown tool"}
```

The keys `location` and `topic` match the properties declared in each tool's `input_schema`. The final branch covers an unrecognized tool name by producing `{"error": "Unknown tool"}`, which is returned to Claude as that call's result.